Mónica Sandhu maintains a support portal where staff can join a customer's session. One morning the joins start failing, and she wants a short list of usual suspects before she spends hours reading logs.

The Zoom plugin, a partner-built Claude plugin in the anthropics/knowledge-work-plugins GitHub repository, has such a list for Zoom Cobrowse. It is the "Cobrowse 5-Minute Preflight Runbook", stored as `RUNBOOK.md` in the plugin's `cobrowse-sdk` skill at `partner-built/zoom-plugin/skills/cobrowse-sdk/RUNBOOK.md`. Its opening instruction is "Use this before deep debugging," and its stated purpose is to catch the most common Cobrowse failures quickly.

Mónica would work through its eight numbered steps: roles, PIN source, JWT claims, session order, distribution pattern, browser and security constraints, quick backend and UI checks, and a fast decision tree. Deeper investigation comes after those.